The error log of a PHP real estate listings site fills with one line on every page load that builds a Claude API client:

```text
Anthropic: ANTHROPIC_API_KEY and ANTHROPIC_AUTH_TOKEN are both set. Using ANTHROPIC_API_KEY.
```

A Ruby worker on the same host prints it a single time at startup.

Both programs use SDK releases for API version `2026-10-21`, pass no credential in code, and find both variables set. Each client sends the key and drops the token: the PHP `authToken` property is empty, and Ruby's `client.auth_token` is `nil`.

The warning appears once for each process. PHP writes it with `error_log()` for the first client built that way, which on a web server comes to once for each request. Ruby sends it to standard error through `Kernel#warn`. To silence it, unset the unused variable. If the token is the intended credential, `ANTHROPIC_API_KEY` is the one to remove.